# Security review checklist for the upgrade to self-hosted Claude Managed Agents 0.20.0

Work through these items before the maintenance window when you upgrade self-hosted Claude Managed Agents from 0.18.0 or an earlier release.

**Database password**

- [ ] Every connection string that uses a password contains `sslmode=verify-full` or `require_auth=scram-sha-256`. With neither, an impostor host can collect the password.
- [ ] If you chose `require_auth=scram-sha-256`, the database and any connection pooler support SCRAM authentication, which that option depends on. The Docker Compose stack's own string can stay as it is.

**Secrets**

- [ ] You have worked out which secrets to replace, since earlier releases could expose secrets.
- [ ] Vaults and credentials that were archived before 0.20.0 are deleted, or their deletion is scheduled. Either side of the upgrade works. If they are left archived, their secrets can remain in your database or secret manager.

**Sandbox network, Kubernetes only**

- [ ] Pings from sandboxes are confirmed as blocked. Some network plugins let pings bypass network policies, which could give a sandbox a way to send data out.

**Identity and roles**

- [ ] If a service of yours trusts session metadata in headers or agent tokens, only trusted people hold the `developer` role. In 0.20.0, a `developer` can set that metadata to pose as another person.
- [ ] If you run your own authorization service, its rules and your settings are updated. Skipping this means that the server doesn't start or that the rules allow more than you intend.

**Git repositories**

- [ ] For each repository that sessions use, you know who can commit. Release 0.20.0 tells agents to follow the skills in the repository's `.claude/skills` directory.